**File store bucket: setup rules and access grants**

A file store bucket for the preview Files API of self-hosted Claude Managed Agents on Kubernetes has to be private and dedicated to this use, without rules that delete, archive, or lock objects. On AWS it belongs in the same account as the server's identity. The server's workload identity then receives access:

- **Amazon S3:** get, put, delete, and list objects, and abort multipart uploads
- **Google Cloud Storage:** the Storage Object User role
- **Azure Blob Storage:** the Storage Blob Data Contributor role